**Q: Beginner here. How do I see which datasets a BigQuery project has, check who can access one, and make a new one?**

Three BigQuery REST calls cover it, per the bigquery-api skill in Anthropic's claude-tag-plugins repository, with `{p}` as the project and `{d}` as the dataset. `GET /projects/{p}/datasets` lists datasets and takes `all` (to include hidden ones), `filter` (written as `labels.key:value`), `maxResults` and `pageToken`. `GET /projects/{p}/datasets/{d}` returns one dataset's `location`, `defaultTableExpirationMs`, `labels` and `access[]`, its access control lists (ACLs). `POST /projects/{p}/datasets` creates a dataset from this body shape:

```
{"datasetReference":{"projectId","datasetId"},"location":"US","description","defaultTableExpirationMs","labels"}
```